**Is the GA4 Skills plugin in the Claude marketplace an official Google product?**

No. GA4 Skills by Automations.app is made by Automations.app, and its Claude marketplace listing states that it is "not created or endorsed by Google." The plugin is an independent set of skills for Google Analytics 4, usually shortened to GA4. Automations.app describes those skills as read-only. So although the plugin's name and subject matter refer to Google's analytics product, the developer behind it is a separate company, and the plugin should be treated as third-party work offered through the Claude marketplace.